**Seed documents in the litigation-legal cold-start interview**

Seed documents are exemplars that a user shares during the cold-start interview of the litigation-legal plugin (anthropics/claude-for-legal), such as a board memo, hold template, demand letter, risk memo, case theory memo or seed brief. The user has three options for each upload: paste the contents, share a file path, or say "skip for now." If the user skips, the gap is flagged in the practice profile, the configuration file that the interview writes, so it can be filled later. The skill tells Claude to make the request and then actually wait.